Validation, refinement and decision-making become the human role with Claude Cowork, in one executive's view, and "repetitive rework" does not. The same executive said that the product lets teams take on work "at a scale that was hard to justify before." Both remarks, which appear in Anthropic's deployment guide, belong to Joel Hron, the CTO of Thomson Reuters, a company that piloted Cowork across teams that don't typically build software.